In two weeks of testing, a public library's cataloging agent never once stopped to ask for anything, although it ran shell commands and called the library's own record-updating function. The developer had left all permission settings untouched.

That is how the defaults work in Claude Managed Agents (beta). The agent toolset, which holds the built-in tools, defaults to `always_allow`, so every call runs without approval. Custom tools, which your application executes, also default to `always_allow`, so every call reaches your code with no check.

Set policies explicitly. In this Python toolset, any tool enabled later without its own policy uses `always_ask`:

```python
tools = [
    {
        "type": "agent_toolset_20260401",
        "default_config": {
            "enabled": False,
            "permission_policy": {"type": "always_ask"},
        },
        "configs": [
            {
                "name": "read",
                "enabled": True,
                "permission_policy": {"type": "always_allow"},
            },
        ],
    },
]
```

Give the record-updating custom tool `auto` or `always_ask`, and have the application run only the calls that were allowed.